Stopping partway through the stack installation is intended when a new self-hosted Claude Managed Agents deployment on Kubernetes will use the standard `runc` container runtime for its sandboxes. The operator halts ahead of the last `helm install`, once the sandbox values file has been saved. That file needs `eks`, `aks`, or `generic` as its `platform` for `runc` to be used, and its name is `cma-values.yaml`.